A codebase containing one SQL injection vulnerability tends to contain others, and buggy code may have copies or additional call sites elsewhere. For that reason, a fixed vulnerability should lead to a model-driven hunt for variants at two levels, called "same class" and "same pattern" respectively. Afterward the threat model (the team's decision about what counts as a vulnerability) gets updated with validated findings and patches, closing the loop. The recommendation comes from "Using LLMs to secure source code," published by Anthropic.